`thinking: {type: "disabled"}` turns thinking off on Claude Haiku 5.5, subject to two limits in the Claude API. It is accepted when `effort` is `high` or below, and it returns HTTP 400 when `effort` is `xhigh` or `max`. A per-message effort change while thinking is off also returns 400.

Accepted on Claude Haiku 5.5:

```json
{
  "thinking": {"type": "disabled"},
  "output_config": {"effort": "high"}
}
```